Logged `usage` objects and a cloud provider's billing view are the two fallback sources for profiling Claude spend when organization reports do not show the traffic. They come into play for applications on Vertex AI, Microsoft Foundry or Amazon Bedrock. A developer should first ask whether the traffic shows up in an organization with accessible reports, and should not presume it does, because those three platforms go unlisted in the Usage and Cost Analytics API's documentation.